Helping new contributors understand a project's standards is the expected result of one example workflow for Claude Code Action. To get there, its prompt directs Claude to look at adherence to coding standards, unit and integration test coverage, documentation of new features, possible breaking changes and license header requirements. Claude is told to "be welcoming but thorough" and to leave code-specific feedback as inline comments. The example is "Review PRs from External Contributors" in the anthropics/claude-code-action solutions guide, which notes that it doesn't run Claude on fork pull requests as written.